**Q: Can `system` hold two separately cached pieces in the Claude Python SDK? And does their order matter?**

Yes to both. Pass `system` to the Messages API as a list of text blocks, and give each block its own `cache_control` breakpoint, the marker that ends a cached segment:

```python
system=[
    {"type": "text", "text": instructions,
     "cache_control": {"type": "ephemeral"}},
    {"type": "text", "text": documents,
     "cache_control": {"type": "ephemeral"}},
]
```

Put the static instructions first, since they rarely change between requests. A change invalidates its own segment and everything later, so with this order an update to the RAG documents leaves the tools and instructions caches intact.

On models with preserved thinking, editing the documents mid-conversation can return a 400 error when thinking blocks are sent back. Send such updates in a new message on those models.